Priya runs operations for a tutoring company, and she wants one screen that shows each online class's topic and updates as students arrive and leave. Her developer finds a starting point in the Zoom plugin (`partner-built/zoom-plugin` in the anthropics/knowledge-work-plugins repository). Its use case "Meeting Details with Event Subscription" includes a "Complete Integration Example", a Node.js Meeting Dashboard Integration.

The example chains two skills because the job has two halves. The zoom-rest-api skill gets the meeting details, and the webhooks skill supplies real-time event updates, which Zoom sends to the app when something happens in the meeting. Three modules carry the work:

```javascript
const express = require('express');
const axios = require('axios');
const crypto = require('crypto');
```

Express serves the routes, axios calls Zoom, and crypto computes the hashes that check incoming webhooks.